Three jobs have to be done inside a network that exposes private Model Context Protocol (MCP) servers to claude.ai through a Claude Enterprise MCP tunnel. Dialing out to Anthropic with a connect token falls to `tunnel-client`. Picking the right route from a request's hostname falls to `mcp-proxy`. Creating and renewing the proxy's certificate falls to `setup`. These are the typical parts of one deployment on a host or in a cluster, and that deployment is known as an install.